**Marked Completed, yet the check reports `failed`**

A control was attested as Completed (`completed`) after you began running daily comparisons, through an `attested`, `changed`, or `renewed` activity. The first time you compare that activity, the Compliance API's Security posture endpoint gives `status` `failed`, a non-null `current_value`, and a `null` `attestation`. The risk is that the Security posture page shows Passed for a check that fails. Skip the usual wait for a second run and send it to review now, as row 6 of the daily check directs.